The Claude Console changed addresses on January 12, 2026, moving to `platform.claude.com` as part of Anthropic's Claude brand consolidation. From that day, the earlier address, `console.anthropic.com`, began redirecting to the new one. The redirect is automatic, and Anthropic stated that existing bookmarks and links would continue working through it.